# Review comments on a change that shrinks a Claude API agent's prompt

**The proposal.** A support agent on the Claude API sends long instructions in `system` and many tool definitions in `tools`. The author wants to rewrite the instructions and tool descriptions, which date from an older model, move rarely used tools behind tool search, and apply everything to live conversations on deploy.

**Comment 1: the motivation is sound.** Time to first token (TTFT) is the delay before the response begins. Each input token that is not read from the prompt cache lengthens TTFT, and it does so on every call that carries it. An agent that makes many calls pays for uncached instructions many times.

**Comment 2: do not assume the rewrite is shorter.** Auditing instructions, skills and tool descriptions written for older models is a legitimate way to trim. The same audit can also expand a tool whose description was too thin. Please time the resulting diff the way you would time any other change.

**Comment 3: deferral fits here.** With tool search, deferred tool definitions stay outside the model's context until Claude loads the ones it needs. Skills offer the equivalent for instructions, so the rarely used procedures in `system` are candidates too. Loading on demand can add a call, so run the eval before keeping either change.

**Comment 4 (blocking): change the rollout.** These edits touch `system` and `tools`. A change to the tools, or an edit to anything already sent, can restart the prompt cache. Apply the new configuration between conversations, and let conversations in progress finish with the one they started with.